`UserMessageParam` represents a user message in the Anthropic C# SDK, and it goes in the `Messages` list of a Messages API request:

```csharp
Messages = [new UserMessageParam { Content = "Hello, Claude" }]
```

Go builds the same thing as `anthropic.NewUserMessage(anthropic.NewTextBlock("Hello, Claude"))`, and Java calls `.addUserMessage("Hello, Claude")` on the params builder. The Python, TypeScript, PHP and Ruby SDKs accept a plain map in which `role` is `user` and `content` holds the text.